A hobbyist building a desktop study-group app in C++ joins a Zoom video session, and then nothing happens: none of the functions she wrote to react to events ever run. She wants to know where to look first.

The `video-sdk/windows` skill, part of the partner-built Zoom plugin in the GitHub repository anthropics/knowledge-work-plugins, puts this symptom at the top of its list of critical issues for the Zoom Video SDK for Windows. Callbacks, the handlers the SDK invokes when events occur, fail to fire when the app lacks a Windows message loop. By the skill's own estimate, that missing loop explains 99% of issues. Her fix is to add a message pump to the main loop so Windows messages get processed; the skill's guide `troubleshooting/windows-message-loop.md` covers the details.